A `null` in place of an RBAC Group's Claude Code managed settings signals that the group's settings document has become unreadable. The remedy is to replace the document. While the document is readable, the same spot in the response contains it as a map. This is the `settings` field on `BetaClaudeCodeRBACGroupManagedSettings`, the object returned by Get RBAC Group Claude Code Managed Settings in the Claude API, a beta endpoint that only Claude Enterprise organizations can use.